**Three Media Skills Compared: Bulk Photo & Video Upload for Etsy**

The Claude marketplace plugin Bulk Photo & Video Upload for Etsy is made up of a Makebox connector, which connects to mcp.makebox.ai, and five skills, meaning named tasks that each suit certain seller requests. The full set is add-listing-videos, bulk-upload-photos, find-photo-gaps, main-photo-and-alt-text and photos-for-options. Three of them are compared below.

**What each one does**
- bulk-upload-photos uploads product photos, and it matches every file to its listing before doing so.
- add-listing-videos puts a video on a listing or swaps the video that is already there.
- photos-for-options links listing photos to Etsy options such as colours or styles.

**Where the media comes from**
- For bulk-upload-photos, the input is a folder or links, and the destination is one or many Etsy listings.
- For add-listing-videos, the video comes from the computer or from a link and goes to an Etsy listing.
- For photos-for-options, the material is the listing's photos, which are tied to options so that a buyer who makes a choice sees the right picture.

**When each is meant to be used**
- A seller who wants to add, bulk upload or import photos to Etsy listings needs bulk-upload-photos.
- Someone who wants to upload, replace or remove a listing video needs add-listing-videos, which also covers questions about what video Etsy accepts.
- Variation photos, or a photo for each colour, call for photos-for-options.

The two upload skills divide by media type, with both accepting links, while photos-for-options deals with which picture goes with which option.